**Listing the hooks file just to be safe**

Building his first plugin, a computer science student named Yusuf worried that his hooks wouldn't run unless he pointed to them. He added the path `hooks/hooks.json` to the `hooks` field in `plugin.json`. The checks for the Claude plugin directory, which run when he selects **Validate** in the developer portal, now return a warning about it.

The entry is unnecessary. Claude Code loads `hooks/hooks.json` automatically, so the file doesn't belong in the `hooks` field of `plugin.json`. The result of listing it there is a warning, not a blocking finding.

Yusuf clears the warning by removing `hooks/hooks.json` from the `hooks` field. The file itself stays where it is, in the plugin's `hooks/` folder, and Claude Code picks it up from there.